"I can't code, so hosted agents are probably not for me," says an account executive who closed the documentation after a page about schedules, tools and credential vaults. Shahboz Ibragimov, a sales rep on Anthropic's Japan team, wrote in October 2026 that he had made the same assumption about Claude Managed Agents (beta), Anthropic's managed agent infrastructure. He thought it was for developers who can build and maintain infrastructure, and he tried it anyway because his agents already existed and only had to be moved over.

He found that he didn't need to be a developer. He described each agent's job in plain language, Claude wrote a few short setup scripts, and he ran them from the terminal on his laptop. He reported having no infrastructure to look after since then. For someone starting from scratch, the Console also has a quickstart with ready-made agent templates.